**Q: Any way for admins to get alerted when someone hits their token cap in Claude Desktop on 3P?**

Yes, through your telemetry collector. When the per-user limit set by `inferenceMaxTokensPerWindow` stops Claude on a device, that device sends the event `custom3p_token_limit_reached` to your collector, which can alert an admin.

The event is sent only when two conditions hold: `otlpEndpoint` is set, and `otlpDesktopLogLevel` is not `off`. The limit itself must also be active, and `inferenceMaxTokensPerWindow` has no effect unless `inferenceTokenWindowHours`, the window length in hours, is set too. If a user reports being stopped by the limit and no event arrived, check `otlpEndpoint` and `otlpDesktopLogLevel` first.